A wedding photographer has built an agent that drafts a quote whenever a couple submits her enquiry form. A friend tells her to finish by setting it to run on a timer, and she isn't sure that makes sense.

Anthropic's launch-your-agent skill would skip the timer here. It treats a scheduled deployment, the Claude Managed Agents feature that starts runs on a cron schedule, as the right ending only when the agent's job actually repeats on a clock. Its examples are a weekly digest, a nightly sync and a market-hours poll.

Her quotes are triggered by an event, the arrival of an enquiry. For on-demand or event-driven use cases the skill closes with a launch script or a webhook trigger instead. A separate agent that summarized her bookings every week would suit a scheduled deployment.